The `review-pr-ci` command in anthropics/claude-cookbooks closes with a warning marked "Important" about `gh pr review`, the call that posts a review to GitHub. According to the command, `gh pr review` produces no output on success. Claude is therefore told to run it a single time, in these words: "Only run this command once - do not retry if there is no output, as that indicates success."